**Q: Who pays when I use Claude in Slack, me or my company?**

That depends on how you reach Claude. With Claude Tag, Anthropic's Slack integration in beta on Team and Enterprise plans, tagging @Claude in a channel is billed to your organization. A direct message to @Claude is billed to your own Claude account.

The split matches whose access Claude is using. In a channel, Claude acts under the organization's identity with the tools an admin set up for that channel. In a direct message, it has the capabilities you enabled in your own account. So a task handed off in a project channel goes on the organization's bill, and the same request sent privately goes on your account.